**Q: As an admin managing Claude Code plugins, what should I know about 2.1.119? I care about pinned dependencies and blocking marketplaces.**

A: The release touched both. On dependencies, plugins that are pinned by another plugin's version constraint began auto-updating to the highest git tag that satisfies the constraint, so they move forward within the allowed range. On blocking, Claude Code 2.1.119 shipped a security fix: `blockedMarketplaces` was made to correctly enforce its `hostPattern` and `pathPattern` entries. If your marketplace block list relies on either of those pattern types, 2.1.119 is the version in which their enforcement was corrected.